The Email List Growth - Automations.app plugin, according to its Claude marketplace listing, spans a range of subscriber acquisition topics. The listing names email list building and lead generation, then signup popups, triggers and audience targeting. It also names content gates, embedded signup forms, lead magnets, ebooks and landing pages as areas its 16 skills address.